Signing a transaction, moving funds and changing state on a blockchain are all ruled out for Claude's tools in one marketplace connector, whose job is limited to retrieving public data. That connector is Etherscan. Its listing makes the promise without exception, saying: "Every tool is read-only: it retrieves public blockchain data and never signs transactions, moves funds, or modifies state."